A library system is building a catalog search helper on the Claude API. Its network restricts outgoing traffic, and IT has allowed Anthropic's inbound IP addresses, the ones a network connects to for the Claude API, Claude Console, and claude.ai. API calls succeed, but developers can't finish signing in to Claude Console from their desks.

Claude Console and claude.ai also load resources from other hosts that the inbound addresses don't cover. Sign-in is one example: it loads a browser check from hCaptcha, and it can fail if that check is blocked. To let the check load, IT should also allow these hosts:

```text
hcaptcha.com
*.hcaptcha.com
```

The same fix applies to staff who sign in to claude.ai on that network. hCaptcha is one example of an outside host, so the IP rules alone aren't enough for everything these two sites load.